Routing accuracy, when evaluating a Claude ticket router, is the percentage of all tickets that reach the appropriate team or individual on the first try. Industry benchmarks often aim for 90–95 percent, although the figure can vary with how complex the support structure is. Its complement is rerouting rate, which tracks the tickets that have to be reassigned after initial routing. Keep that rate below 10 percent; top-performing systems bring it down to 5 percent or less.